Reconciling token logs for a school-lunch menu planner, a developer notices that input counts climb through each conversation by more than the cooks type. He is also unsure whether the reasoning count belongs on top of the output count.

The planner uses adaptive thinking on the Claude API, where thinking appears in two places. When it is generated, thinking is part of `output_tokens`. The value in `output_tokens_details.thinking_tokens` is a share of that total, and adding the two would count thinking twice. Later, because each response is sent back whole, that thinking returns as input on subsequent requests in the conversation.

To see the output that was not thinking, subtract, as in this Python snippet:

```python
output = response.usage.output_tokens
if details := response.usage.output_tokens_details:
    print(output - details.thinking_tokens)
```

In one run of Anthropic's inventory agent on Claude Opus 5.5, a turn's 595 output tokens already contained its 99 thinking tokens.